The Messages API advisor tool, type `advisor_20260301` (beta), is the configurable form of the advisor, the model that guides an executor model during generation. It takes `max_uses`, `max_tokens` and caching options alongside the advisor model. Claude Managed Agents also offers an advisor in beta, but the `advisor` setting in an agent's `multiagent` block has none of the three, and looks like this:

```
"advisor": {"type": "enabled", "model": ...}
```